**Q: If I ask Claude to get the assistant-ui × Claude Managed Agents quickstart working, what do the project's instructions have it do first?**

The project's CLAUDE.md, in `managed-agents/assistant-ui` of anthropics/claude-quickstarts, covers requests to set up, get working or debug the app. Its first instruction is to invoke the `/claude-api` skill, which it calls the source of truth for every SDK call in `app/api/` and every field in `agents/` and `environments/`. Claude is told not to guess field names, because "the beta surface moves."

Second, Claude is told to read `./skill.md` and walk you through its Setup checklist step by step. When something is off, it is supposed to turn to the Gotchas and the debugging table in that same file.